**Q: Paging through `user_usage_report` and got HTTP 410 halfway. Retry the same cursor?**

Retrying won't help; restart from the first page. On the legacy Claude Enterprise endpoint `GET /v1/organizations/analytics/user_usage_report` (scope `read:analytics`), a cursor can expire after the underlying data refreshes, and the request then returns HTTP 410.

Normal pagination works like this: while `has_more` is true, pass the opaque `next_page` cursor as the `page` parameter and keep every other parameter unchanged. When `has_more` is false, `next_page` is null and you are done. Below, `$NEXT_PAGE` holds the previous response's `next_page`.

```bash
curl -G https://api.anthropic.com/v1/organizations/analytics/user_usage_report \
    -H 'anthropic-version: 2026-10-21' \
    -H "Authorization: Bearer $ANTHROPIC_API_KEY" \
    -d 'starting_at=2026-09-01T00:00:00Z' \
    --data-urlencode "page=$NEXT_PAGE"
```